# How to build a per-thread cost breakdown in Python

A team running a Claude Managed Agents multiagent session (beta) often wants to know which model consumed what. Each thread, meaning one agent's isolated event stream inside the session, can report its own `usage`, and it is priced at the model that served it.

Start by listing the threads. The Python SDK call maps to `GET /v1/sessions/{sid}/threads` and sets the `managed-agents-2026-04-01` beta header for you. Here `client` is an SDK client instance.

```python
for thread in client.beta.sessions.threads.list(session_id):
    if thread.usage is None:   # stats and usage are optional
        continue
    print(thread.id, thread.agent.model, thread.usage.list_cost)
```

To refresh one row later, call `client.beta.sessions.threads.retrieve(thread_id, session_id=session_id)`, which is `GET /v1/sessions/{sid}/threads/{tid}`. A thread is archived with `client.beta.sessions.threads.archive(thread_id, session_id=session_id)`, or `POST /v1/sessions/{sid}/threads/{tid}/archive`.

**Label rows with care.** The `agent` field comes in three shapes, and a report keyed on `agent.id` breaks on two of them. A normal thread holds a resolved snapshot with `id`, `name`, `model`, `system`, `tools`, `skills`, `mcp_servers` and `version`. An advisor thread, where an agent consults another model mid-turn, has only `{"type": "advisor", "model": ...}`. A thread whose agent was defined by a workflow or by the coordinator has the `inline` form: the session agent's config minus `id`, `version` and `multiagent`, with its own `name`, `description` and `system`.

**Don't total the column.** Adding the per-thread `usage.list_cost` values will not reproduce the session's figure. The session figure also includes session running time, and every figure is rounded independently. Put the session-level `usage.list_cost` in the total row, because it is the authoritative number, and present the thread rows as a breakdown only.